The "compliance-focused recorder assistant" is the second high-level scenario in the Zoom plugin's Meeting SDK Electron skill. The plugin is a partner-built Claude plugin for Zoom integrations, published in Anthropic's `knowledge-work-plugins` repository. In this design, operator accounts enter meetings through a controlled join flow. The recording module and the raw data module capture meeting artifacts, and the captured data then moves to an internal compliance pipeline.